**Q: An old internal wiki page of ours has Claude's system-messages-inside-the-conversation feature down as "HIPAA: not eligible." Should I correct it, and what scope do I write?**

Correct it: the HIPAA status of mid-conversation system messages is eligible. For scope, write `/v1/messages` with `role: "system"` messages, which is the one endpoint the status applies to. In practice that means Messages API requests where a system instruction is appended to the `messages` array partway through a conversation.

If the wiki page also tracks zero data retention, give it a separate line. That status is eligible too, for the same endpoint, but it comes with a note that restrictions apply to Covered Models. The HIPAA status is stated simply as eligible.